Users of a gardening app often start a chat on a phone and finish on a laptop, which creates a new session ID. Fearing that Claude Sonnet 5.6 will reject the earlier reasoning, the developer strips all thinking blocks at each device switch.

That workaround isn't needed. On models with preserved thinking, such as Claude Sonnet 5.6, the prefix check tests each thinking block against its own record. The API compares what precedes the block in the current request with what the block's `signature` recorded when Claude produced it. Only content matters. Sessions, IDs, and users are ignored, and the previous request plays no part.

The laptop's request passes as long as it carries the same `system`, `tools`, and earlier messages, with assistant turns exactly as returned. A forked copy of the conversation passes for the same reason.